**Which models accept `system.message` in Managed Agents?**

*I figured any recent Claude model could take extra system context mid-session. My Claude Managed Agents agent runs on Claude Sonnet 5. Am I covered?*

You are not: Claude Sonnet 5 does not support `system.message`, the event that appends system-level context to a session already underway. The event is model-gated, and these models support it:

- Claude Fable 5.2, Claude Fable 5.1 and Claude Fable 5
- Claude Mythos 5.2, Claude Mythos 5.1 and Claude Mythos 5
- Claude Opus 4.8 and later
- Claude Sonnet 5.5 and later
- Claude Haiku 5.5

In the Sonnet line, support begins with Claude Sonnet 5.5. The check applies to the agent's primary model, and an unsupported one causes a `model_does_not_support_mid_conversation_system` validation error.